Lucía's recipe planner has worked well for her own catering team, secured by one fixed token that never changes. Now she wants it publicly listed so that other cooks can find it.

Her planner is an MCP app, an MCP server that also serves interactive in-chat widgets, and the `build-mcp-app` skill in Anthropic's `mcp-server-dev` plugin sets out what directory submission requires. Authentication must be either OAuth or authless (`none`). Static bearer authentication, the fixed-token arrangement that Lucía uses, is for private deployment only and blocks listing, so she has to switch before submitting.

Two more items are required: tool `annotations` and 3–5 PNG screenshots. The skill's contact picker example shows what annotations look like on a tool:

```typescript
annotations: { title: "Pick Contact", readOnlyHint: true },
```

For more on submission, the skill points to its file `references/directory-checklist.md`.